**Matching the header name your MCP server expects**

If a remote MCP server reads its credential from a standard header like `x-api-key`, `x-auth-token`, or `authorization`, you can select that name directly when you add the server to Claude as a custom connector, since the listed names are open to all connectors. A server that expects some other name calls for **Custom header**, found under **Request headers** in the **Add custom connector** dialog. Names typed there work only once Anthropic has approved them; saving an unapproved one produces an error.